**Q: I'm writing a Claude Code mod that forks off a tiny side task. My session runs at high effort, and that seems like overkill for the side task. Can the fork use less?**

It can. Claude Code 2.1.318 (November 4, 2026) added an `effort` option to `$.model.fork`, the call a mod uses for that kind of side job. Set `effort` to `low` and the quick job runs at `low`, whatever effort level the session itself is using.

You can also check what happened afterward. The result of `$.model.fork` reports the effort that was sent, so your mod can read that value to confirm the level used for the request. The option arrived in 2.1.318, so run `claude --version` if you are unsure whether your installation has it.